A programming instructor wants a nightly script that has Claude Code comment on forty student repositories. Any student could have committed configuration that launches commands automatically, and the instructor doesn't want those commands running on his laptop.

The concern is hooks, the user-defined commands that Claude Code executes at points in its lifecycle. A `claude -p` run is non-interactive, so Claude Code shows no workspace trust dialog, treats the folder as trusted, and runs hooks from the repository's settings files. Command hooks execute with his full user permissions.

Before scripting `claude -p` over a repository he didn't write, he has three options:

* Review the repository's `.claude/` settings files.
* Start Claude Code with `--bare`.
* Turn hooks off for that run by passing `--settings '{"disableAllHooks": true}'`.

With forty repositories, adding one of the two flags to the script's `claude -p` call saves reading each student's settings by hand.